Learning Commons is Anthropic's co-developer for some of the materials in the anthropics/k12-teacher-skills repository, which holds the agent skills included with Claude for Teachers. The co-development applies where it is noted in the repository. According to the README, the two organizations collaborated to help Claude create classroom materials that are grounded in academic standards and follow best practices from learning science research.